**Q: My understanding is that the ClickFunnels connector for Claude only handles funnels and contacts. I'd need something else for my blog and workflows, right?**

No, its stated coverage is wider than that. According to its listing in the Claude marketplace, the ClickFunnels connector works across every major area of ClickFunnels. The areas it names are funnels, contacts, courses, emails, store, forms, blogs, sites and workflows, so blogs and workflows are both on the list. Keep in mind that coverage and access are separate matters: when you connect, you pick the workspaces Claude can reach and grant read/write permissions per category, and Claude's access is scoped to those grants on every request.